Add Federation Rule Workspace, the Claude API endpoint that enables a workload identity federation rule for a workspace, can be called with curl as shown below. The rule ID comes from `$FEDERATION_RULE_ID` and the workspace ID is sent in the JSON body. Despite the variable name `$ANTHROPIC_API_KEY`, the bearer value must be an OAuth access token with the `org:admin` scope, since Admin API keys are not accepted.

```bash
curl https://api.anthropic.com/v1/organizations/federation_rules/$FEDERATION_RULE_ID/workspaces \
    -H 'Content-Type: application/json' \
    -H 'anthropic-version: 2026-10-21' \
    -H "Authorization: Bearer $ANTHROPIC_API_KEY" \
    -d '{
          "workspace_id": "wrkspc_01AbCdEfGhJkLmNpQrStUvWx"
        }'
```